Kai, a cybersecurity startup, set out to run every phase of Continuous Threat Exposure Management (CTEM) autonomously, as fast as attackers move and as accurately as a senior analyst. CTEM is the process of identifying, prioritizing, validating, and remediating exposures. According to its case study on claude.com, Kai's obstacle was distilling intelligence from unstructured data at scale, so it needed a model that could produce analyst-grade intelligence across millions of signals without sacrificing accuracy.